The author of a code-review bot is about to let Claude tune it against an eval. She has a free afternoon and doesn't know whether she'll be interrupted every few minutes or left uninformed for hours.

The `/claude-api hillclimb` workflow handles this with one question before the loop starts: how many rounds to run before checking back in. A round is one change followed by an eval run. There are three options:

- **Until plateau** (recommended): continue until the target stops improving meaningfully or a guardrail metric, one that must hold steady, regresses outside noise, then report.
- **One round at a time:** propose, run, report, ask again. This suits steering each change.
- **N rounds:** run a number she types, report, and ask whether to continue.

Her answer sets both the stopping condition and the check-in cadence. Between check-ins the loop runs autonomously.